# Design note: routing web fetch through a managed MCP server

**Product:** Claude Desktop on 3P, remote entries in `managedMcpServers`.

**Mechanism.** Web fetch is the built-in tool, named `WebFetch`, with which Claude retrieves pages. The `replacesBuiltinTools` object on a remote server entry makes it obtain every page through a tool of that server. Its one child, `replacesBuiltinTools.WebFetch`, is a string holding the tool's name. With that child unset, Claude Desktop keeps its own fetch.

```json
"replacesBuiltinTools": { "WebFetch": "get_page" }
```

**Contract for the tool.** Here `get_page` must return the page as text, and it receives the address in an argument called `url`. Permission rules and hooks are still written on `WebFetch`. Where a `domain:` deny or ask rule exists, the tool must also return `destination_url` in its structured content.

**One server only.** Setting `replacesBuiltinTools` on more than one server turns web fetch off.

**Where network control moves.** The server decides what it can reach. Neither `allowedEgressHosts` nor the sandbox limits its requests, so any restriction on destinations at the network level belongs on the server.

**Closing the gaps.** The replacement does not reach three cases: older app versions, Claude Code outside the app, and groups that are not given this server. Listing `WebFetch` in `disabledBuiltinTools` as well covers them.

**Availability.** Web fetch now depends on the connector being on. A person who has been given this server and has it switched off loses web fetch.